`url_not_allowed` on every web tool call in a multiagent Claude Managed Agents session is the result of disjoint `allowed_domains` lists. Allow-lists along the path from the coordinator to a roster agent (an agent it delegates to) are intersected, and lists with nothing in common leave no reachable host. The tool stays available to the agent, and its description tells the model about the situation, but each call fails. Keep a roster agent's allow-list inside the coordinator's to avoid this.